The prompt of the `/feature-dev` command, part of the Feature Development Plugin in anthropics/claude-plugins-official, lists five core principles for Claude:

- **Ask clarifying questions** about ambiguities instead of assuming.
- **Understand before acting**, by reading and comprehending existing code patterns first.
- **Read files identified by agents** after those agents complete.
- **Simple and elegant**: prioritize readable, maintainable, architecturally sound code.
- **Use TodoWrite** to track all progress throughout the work.